A marketing analyst began every morning sorting through her inbox and spent each Monday pulling the same numbers. She wanted those routines to happen without her starting them by hand each time.

When Anthropic announced computer use in Claude Cowork and Claude Code, it described Dispatch, a feature for one continuous conversation with Claude from phone or desktop, as handling this kind of request. With Dispatch, Anthropic said, a user could tell Claude to check their emails automatically every morning or to pull some metrics every week. A user could also have it spin up a Claude Cowork or Claude Code session for a report or a pull request. Dispatch in Claude Cowork has since been retired, as Anthropic stated in an update of December 11, 2026.